Existing permissions, timeouts, and result-size limits stay in force when Claude works with data in Starburst catalogs through the Starburst plugin, according to that plugin's listing in the Claude marketplace. Under those controls, the listing says, Claude can carry out governed data discovery, do lightweight sampling, and execute analytical queries across the catalogs. The component that both enables these activities and enforces the controls is the Starburst MCP server, which exposes a secure, read-only SQL tool for Claude.